The Claude Console's Organization page is located at platform.claude.com/settings/organization. After logging in to the API Console account, a person uses this page to enter a tax or VAT ID for an organization that has already been created, or to modify the ID it currently holds. Edits are completed by clicking "Save changes".